**Q: Need the exact JSON spec for a tool that lets Claude bundle several tool calls. Got one?**

This is the batch tool specification from the Claude Academy course "Claude with Amazon Bedrock":

```json
{
  "name": "batch_tool",
  "description": "Invoke multiple other tool calls simultaneously",
  "input_schema": {
    "type": "object",
    "properties": {
      "invocations": {
        "type": "array",
        "description": "The tool calls to invoke",
        "items": {
          "type": "object",
          "properties": {
            "name": {
              "type": "string",
              "description": "The name of the tool to invoke"
            },
            "arguments": {
              "type": "string",
              "description": "The arguments to the tool, encoded as a JSON string"
            }
          },
          "required": ["name", "arguments"]
        }
      }
    },
    "required": ["invocations"]
  }
}
```

Claude fills `invocations` with one entry per tool call. Each entry needs a `name` and an `arguments` value, and `arguments` is a JSON-encoded string rather than an object. The specification only describes the tool, so you still have to write a function that handles the call and runs the listed tools.